Before comparing a reported "first token" figure for a Claude API application with any other number, check where the timer stops in the code or logs. A timer that stops on the first output following Claude's thinking records what Anthropic's latency optimization guide calls time to first visible output, although many people call it TTFT. A timer that stops on the earliest token, thinking or otherwise, records what the guide reserves the name TTFT (time to first token) for.